Who removes encrypted prompts, responses, and model reasoning once their time in the customer's bucket has run out? Anthropic does so when the bucket is on Amazon S3 and the workspace is on Claude Platform, with the caveat that old versions and some objects remain longer. Lifecycle rules belonging to the bucket do so when it is on Google Cloud Storage. Bucket type therefore decides how Sealed Safety Data is deleted in Enterprise Frontier Safeguards (EFS), a feature in beta.